Daniel has just created his own GitHub App for the Claude Code Action, and a freshly downloaded `.pem` private key file sits on his laptop. He is unsure how the workflow is supposed to reach the app's credentials. They belong in two repository secrets, added under the repository's Settings → Secrets and variables → Actions. The first, `APP_ID`, holds the GitHub App's ID, which appears in the app settings. The second, `APP_PRIVATE_KEY`, holds the contents of the downloaded `.pem` file, so Daniel pastes the text of the file as the value. His workflow can then read both when it generates a token for the app:

```yaml
app-id: ${{ secrets.APP_ID }}
private-key: ${{ secrets.APP_PRIVATE_KEY }}
```